**What does "Credit balance is too low" mean in Claude Code? I wasn't aware I had a balance.**

The error appears in either of these forms:

```text
Credit balance is too low
Credit balance too low · Add funds: https://platform.claude.com/settings/billing
```

It has two possible causes. The first is that your Console organization has run out of prepaid credits. The second is that Claude Code is sending your requests with a Console API key when you meant to use your subscription.

If you have a Claude subscription and didn't expect prepaid credits to be involved, check the second cause: run `/status` and look at the `API key` row.